**Why do some of my Claude Managed Agents sessions never send `span.outcome_evaluation_*` events?** I subscribed to them everywhere, but the ordinary chat sessions stay silent.

Those events come only from outcome-oriented sessions, meaning sessions given a goal and a rubric through `user.define_outcome`. Defining an outcome in Managed Agents (beta) provisions a grader, and three events track its work:

- `span.outcome_evaluation_start`: the grader has begun evaluating one iteration loop.
- `span.outcome_evaluation_ongoing`: a heartbeat sent while the grader runs.
- `span.outcome_evaluation_end`: the evaluation cycle is over, either because the grader finished or because the session was interrupted while the outcome was active.

To follow what the agent itself is doing toward the outcome, such as its messages and tool use, read the `agent.*` events on the same stream.